Getting Claude to cite a policy handbook that a client-side tool had just fetched depends on the tool result being able to hold citable material. Anthropic launched that support on the Claude Platform on September 3, 2025. The capability applied to results of client-side tools, and it is known as citable documents in client-side tool results.